Inspecting outbound requests from the server behind a customer-support agent, a developer finds headers that nobody on his team wrote. A second deployment, which uses Amazon Bedrock for model calls, doesn't show them.

These come from self-hosted Claude Managed Agents. When the Claude API is the inference provider (the service that answers the server's model calls), each model call carries up to three headers that hold IDs generated by the team's own server:

| Header | What it holds |
| --- | --- |
| `anthropic-managed-agents-session-id` | The ID of the session that the call serves |
| `anthropic-managed-agents-agent-id` | The ID of that session's agent |
| `anthropic-managed-agents-environment-id` | The ID of that session's environment |

Under any other inference provider, the server never sends them, which accounts for the second deployment. Since the count is up to three, any request checks that he writes shouldn't require all three on every model call.